A team running a hotel booking assistant on Amazon Bedrock (bedrock-runtime) wants to tell Claude, ten turns into a chat, that the guest's loyalty tier has changed and different rules now apply. Their service calls the Converse API, and they have been rewriting the opening instructions each time, which throws away the prompt cache.

Mid-conversation system messages solve the caching problem. The application appends an entry with `role: "system"` to `messages` at the point where the new rule starts, and the cached prefix before it stays intact. On Amazon Bedrock (bedrock-runtime) this Messages API feature works through InvokeModel only, and Converse does not support it. The team therefore needs to send these requests through InvokeModel, on a model listed for that platform such as Claude Opus 5.6. Otherwise the instruction belongs in the top-level `system` field.